Ingrid leads a small team that builds an invoicing assistant with Claude on Amazon Bedrock. In a planning meeting a new hire asks a fair question: how can Claude know which values their invoice function needs, and in what shape?

The answer is the tool's JSON schema, written as a `toolSpec` with `name`, `description` and `inputSchema`. The schema acts as a contract between the developer's code and Claude. When Claude decides to use the tool, the schema ensures that it knows exactly what information to provide and in what format. This clear communication is what makes tool use reliable and effective. Ingrid asks the team to treat the schema that way: `inputSchema` holds the detailed specification of every argument, and each property gets a detailed description of what it does and how to use it.